# Reference card: limits and errors for remote session messages

Endpoint: `GET /v1/compliance/apps/sessions/remote/{session_id}/messages` in the Compliance API, which returns the transcript of a remote (cloud) session to Claude Enterprise organizations.

## Size parameters

| Parameter | Default | Upper bound |
| --- | --- | --- |
| `limit` | 100 messages | 1,000 messages |
| `tool_use_input_max_bytes` | 10,000 bytes | `-1` for about 1 MiB per string |
| `tool_result_max_bytes` | 10,000 bytes | `-1` for about 1 MiB per string |

The `limit` value is a ceiling and not a promise. When a response hits its size limit, the page stops early, so receiving 60 messages after asking for 100 does not show that the transcript is finished. Send each `next_page` value back as `page`, as on the remote session list endpoint, until `next_page` is `null`.

The byte caps apply to tool blocks. A tool input that the cap has cut is invalid JSON, so it should be refetched with a higher cap before any parsing. In organizations where Claude passes connector text through a file, `tool_result_max_bytes` also governs the `[Text from file ...]` entries at the end of a tool result: each is cut to 10,000 bytes unless you ask for more with `-1`. The counterpart for chat messages is `tool_result_max_chars`, which defaults to 10,000 characters.

## Errors

| Status | Cause |
| --- | --- |
| 400 Bad Request | A byte cap set to `0` |
| 404 Not Found | The session is `pending` |
| 404 Not Found | The session was deleted |
| 404 Not Found | The session does not exist |
| 404 Not Found | The key cannot read the session's organization |

Since four situations share the 404 status, a correct session ID can still produce it.